Having Claude click and type inside Mac apps takes some setup: Accessibility and Screen Recording must be allowed in System Settings, and the feature must be switched on in Settings > This Mac. Team and Enterprise members have an earlier step, since an Owner has to enable it for the organization. Once running, the user approves apps rather than individual steps, and full control exposes the entire screen to Claude. This beta capability of Claude Duet for Mac, disabled by default, is computer use. No safeguards for it are perfect.